**An empty `input_transformations` list**

`input_transformations` equal to `[]` after a mid-conversation model switch signals that the replayed `thinking` blocks were kept. Claude Fable 5.1 gives this result for blocks from Claude Opus 5 or Claude Fable 5. Two further switches showed the same value on the Claude API: Claude Sonnet 5.5 to Claude Opus 5.5, observed on 2026-10-14, and Claude Opus 5.5 to Claude Fable 5.2, observed on 2026-11-25.